Some organizations number their internal network with public IPv4 addresses that they own, and Claude Code otherwise refuses at sign-in a Claude apps gateway whose hostname resolves to a public IP. Such an organization has a path if one block holds both the gateway and the user's machine; if they fall in different blocks, a private gateway address is the answer. Where one block covers both, administrators declare it in the `gatewayInternalNetworks` managed setting.